# Decision Guide: Which `/ai-inventory` Guardrail Applies?

Anthropic's claude-for-legal repository on GitHub includes the ai-governance-legal plugin, whose `/ai-inventory` skill records each AI system's role (provider, deployer, importer and others) and risk tier under the EU AI Act. The skill gives Claude four guardrails: it must never classify silently, must leave `[verify]` tags in place, must flag substantial modification, and must not declare obligations from a table. The situations below show three of them in use.

**Has the system been changed?** The test is whether the change goes beyond configuration. Whenever it does, Claude is to prompt the user to run `/ai-inventory classify` again, because such a modification can alter the organization's role for that system.

**Is Claude producing an output that contains `[verify]` tags?** These tags, often written as `[verify against current AI Act text]`, mark statements that need checking. The instruction is to keep them in outputs. The skill rejects the idea that they are cautious padding: "They are not hedging — they are the point."

**Is the user asking what obligations apply to a system?** Claude is told to work through the analysis in conversation instead of announcing an answer from a role-and-tier table. The skill gives three reasons: article mapping is complex and the AI Act is phasing in through 2027, a confident but wrong statement about a compliance obligation ends up in a board memo, and the lawyer owns the obligation analysis.

**Does the obligation analysis need a formal record?** In that case Claude routes the matter to `/aia-generation`, the plugin's command for producing a full impact assessment.